# Saved Agent, Version, Session: Where a Setting Comes From

In Claude Managed Agents (beta, header `managed-agents-2026-04-01`), an *agent* is a saved, versioned configuration, and a *session* is created with a reference to it. The `agent` field on session create decides how much of the saved configuration the session uses unchanged.

Two forms change nothing. A bare ID such as `agent="agent_abc123"` picks up the agent's latest version. The reference `{type: "agent", id, version}` fixes the session to the version it names.

The third form, `agent_with_overrides`, replaces selected fields for one session only. It can replace `model`, `system`, `tools`, `mcp_servers` and `skills`; you list only the ones you want changed, and `version` may be included or left out. In Python, the value of `agent` could be:

```python
agent = {
    "type": "agent_with_overrides",
    "id": "agent_abc123",
    "model": {
        "id": "claude-opus-5-6",
        "effort": "xhigh",
        "inference_geo": "global",
    },
}
```

Both extra keys in this `model` override take effect. `inference_geo`, which is either `"us"` or `"global"`, pins the geography that serves the model requests, and it is honored in a per-session override just as it is on agent create, where `{id: "claude-opus-5-6", inference_geo: "us"}` pins requests to `"us"`. `effort` sets the effort level for the session.

The `effort` key needs particular care, because the agent's own value does not pass through a `model` override. Suppose the saved agent uses `xhigh` and the override above had only `id` and `inference_geo`. The session would then run at the default effort level of `claude-opus-5-6`, not at the agent's setting. Repeating `effort` inside the override is the way to hold on to a chosen level.